**Is there any way to have our DLP tooling look at prompts before Claude sees them?**

Yes. On August 5, 2026, Anthropic announced a beta feature called inference hooks for exactly this purpose. Inference hooks let an organization's own security tools, including its data loss prevention (DLP) tools, check prompts before those prompts reach Claude. The check happens up front: a governed prompt waits for a verdict from the organization's AI security server, and that verdict is either allow or deny. Anthropic announced the feature in its Claude changelog under the headline "Your security tools can now check prompts before they reach Claude," and it released inference hooks as a beta for Enterprise organizations.